An operations analyst pastes Claude's contract summaries into a weekly report, and she keeps deleting a chatty first line before each one. She has started writing a small find-and-replace rule to strip those openings.

A prompt instruction addresses this at the start. The multi-shot prompt in the Claude Cookbook guide "Summarization with Claude" (August 2024), which sends example summaries along with the document to `claude-sonnet-5-5` through the Messages API, contains this line:

```
Do not preamble. Wrap your entire summary in <summary></summary> tags.
```

A preamble is the conversational opening that can come before the answer. Telling the model not to write one is often a good way to constrain the output to just the answer. The guide notes that this is particularly important when the prompt has few other instructions, which describes her short prompt. She adds the sentence right after the document text.